**Surveys in Claude Enterprise: an introduction**

An organization that rolls out Claude usually has two separate questions about it. One is about volume: how much is the team using it? Usage analytics answer that. The other is about substance: what are people doing with Claude, and what is getting in their way? Surveys, which also appear in the Analytics section, answer the second question. An admin writes short questions, users answer them inside the product, and the aggregated answers are reviewed in the Admin console.

The feature is in beta and is offered on Enterprise plans. One group of Enterprise customers is excluded for now: organizations that use customer-managed encryption keys (CMEK) can't use surveys while the beta lasts. CMEK protections are described as coming soon.

Permission to create and view surveys belongs to Primary Owners, Owners, and Admins. A user on a custom role has the same ability when that role grants Analytics view access.

From the user's side, a live survey is a small card. It arrives at a natural break in the work, which means between tasks in Cowork or after a reply in chat. A task that is still running is never interrupted by a survey.

The card carries the organization's name and tells the user that answers go to the organization's admins, not to Anthropic. Surveys are treated as the organization's own data, so Anthropic accesses them only as necessary to operate the service.